**Q: I volunteer at a pantry and someone mentioned a FreshTrak phone app. What's it supposed to do for the families who come in, and where does Claude fit?**

The FreshTrak mobile app comes from Mid-Ohio Food Collective, the Ohio food bank that makes the FreshTrak pantry platform. Anthropic's case study described the app as launching "this fall." With it, a person can find open pantries nearby, create a profile once, reserve a visit at participating pantries, and arrive with check-in already done. Reservations apply only to pantries that take part. Claude's role was in construction: the Food Collective's team used it to build the app's neighbor-facing flows, meaning the parts that families use directly, and the APIs that feed the app.